A manufacturer's maintenance planners ask Claude about machine schedules all day. An engineer is about to switch off one of two servers behind that connection, and the surviving one has not been checked in months.

When removing one install of a Claude Enterprise MCP tunnel, test a remaining install before stopping the departing one. A member of the organization finds the connector in their connector settings in claude.ai, clicks **Connect** to sign in, and asks Claude to use one of the connector's tools.

A successful answer alone doesn't prove the survivor works, since any connected tunnel client can receive a request. Repeat the call until the `mcp-proxy` log of a remaining install shows `request completed` with status `200` or `202`, reading it with that install's own cluster context, name and directory. Skip the test only if calls already fail on every install.